How much would a camera-comparison site save by letting a strong model assign its spec searches to cheaper ones? The developer needs a rough figure before building anything on the Claude API.

The pattern is called an orchestrator: a frontier Claude model plans, and cheaper worker models do the bulk work. Anthropic's measurements give a direction, not a guarantee. On work larger than any context window, it cost about half as much as the frontier model working solo, and it scored lower. On routine search work it acted as tail insurance, meaning protection against the costliest tasks: about half the average cost, and less still at the expensive tail. That advantage reversed on the harder full set.

Routine spec lookups may therefore benefit, while obscure vintage-lens questions may not. The developer should validate the design as an architecture change on the site's own traffic, hard queries included, reading score and cost per task together.